**Q: Does the Kemory Plugin run anything locally?**

Yes. The Kemory Plugin, a Claude marketplace plugin for persistent cross-session memory, includes a component that is itself named Kemory, and the listing labels it "Runs on your computer." That component is listed separately from the plugin's other contents, which are two skills (`kemory` and `kemory-setup`), two commands (`/login` and `/status`) and six hooks. A local component does not mean that the plugin involves nothing beyond your machine: the `/login` command signs you in to Kemory in the browser, and `/status` checks credentials and API reachability.